**I'm building a plugin marketplace for Claude Code. If validation comes back clean, can I just send it to my team?**

Not yet. A clean validation is only half of the check. A Claude Code plugin marketplace is a directory with a `.claude-plugin/marketplace.json` file that lists your plugins, and you should test it in two ways as you add entries. First, run this in your shell after every edit:

```bash
claude plugin validate ./my-marketplace
```

Second, install from the marketplace on your own machine before you share it. Validation and installation catch different problems. Validation finds things like JSON syntax errors and missing required fields, while a wrong remote `repo` or a relative path to a missing directory only appears when you install the plugin.